To tell whether your company has already applied for the beta Enterprise Frontier Safeguards (EFS) on Claude Models on Google Cloud (Anthropic managed), read the label on its card in the Verification Portal. With no application submitted yet, the next step is to apply, and the card reads **Apply**. An existing application leads either to the terms, through a **Finish setup** button on the application's page, or to waiting for the decision when that button is absent. The card label for this already-applied state is **View**.